**Deciding on memory before the session starts**

Regulars at a bike-repair chain chat with a service assistant that should draw on saved notes about their bikes. The current flow starts the session first, asks for the customer's phone number, and only then tries to connect the notes. That last step never works.

The order is the problem. In Claude Managed Agents (beta, header `anthropic-beta: managed-agents-2026-04-01` on session endpoints), such notes would be attached as a `memory_store` resource, and that type attaches at session-create time only. The endpoint for attaching resources later, `POST /v1/sessions/{session_id}/resources`, handles `file` and `github_repository` resources and does not take a `memory_store`.

The developer should move the phone-number lookup ahead of the session. Once the app knows which memory store belongs to the customer, it includes that resource when it calls `POST /v1/sessions`, or `client.beta.sessions.create` in Python and TypeScript.